The `max_retries()` method exists at two levels in the Anthropic Rust SDK (beta) for the Claude API. On the client builder it sets the default for every request, and chained onto a call it sets the count for that request alone. Left untouched, the SDK retries certain errors up to two times, which makes three attempts counting the first. A value of `0` disables retries.

```rust
// Whole client: no retries
let client = ClientBuilder::from_env().max_retries(0).build()?;
// One request: up to five retries
let message = client.messages().create(params).max_retries(5).await?;
```